Class 4, revision suffix mismatch, in the `data-consolidate` skill of Claude for Manufacturing arises when one system tracks revision on the part identifier and the other does not, as in `4471-B` versus `4471-B Rev 2`. The skill detects it at rung 5 of its key normalization ladder, where a match appears once the revision suffix is stripped. The proposed fix is to strip and match, preserve the stripped revision in its own column, and report that revision data existed on one side only. The revision is never discarded.